After setup of a Claude for Government tenant is done, an administrator may want to review or adjust the spend limits that apply to each person. Those limits come from seat tiers, which are reached through the org view. Look in the page footer for **Switch to org view** and select it. From there, open **People** and then **Tiers**, written as **People > Tiers**.